**Missing icons, previews, and widgets**

When icons, previews, and widgets are absent from Claude Desktop on a Claude for Government device while the app otherwise runs, blocked outbound traffic can be the cause. Telemetry is a separate matter, because endpoints that send telemetry to Anthropic are never contacted in this product. The destinations behind those visual features are the app's non-essential service hosts.